An appliance repair app indexes service manuals full of wiring diagrams. The developer wants each retrieved manual page to reach Claude as one citable unit, with the instructions and the diagram packed together.

The Claude API's `search_result` block, which lets Claude cite your content by `source` and `title`, supports text only. Its `content` array takes text blocks; images and other media are not supported inside it. The written instructions fit there, and the diagram does not.

Where the diagram can go depends on how the result is delivered. In a user message, an image block may sit next to the `search_result` block as a separate item, so the app can send both in one turn. In a `tool_result`, that pairing is unavailable, because a tool result containing any search result must consist entirely of search results.